$19/month, billed annually, is the starting price for 3 data sources in the Windsor.ai plugin for Claude, as stated in the plugin's marketplace listing. Someone who needs only 1 data source can stay on the free-forever plan, which asks for no credit card. Any setup with more than one source, such as Meta Ads together with Google Ads, calls for a paid Windsor.ai plan.